**I handle our budget, and someone told me that US-only inference raises our whole Claude Enterprise bill by 10%, seats included. Should I plan for that?**

Don't multiply the seats. Turning on US-only inference, the setting on usage-based Claude Enterprise plans that keeps Claude's model processing in the United States, leaves your seat fees exactly as they are. The 1.1x rate touches usage only.

Not all usage is affected, either. The 1.1x multiplier on standard API rates applies to Claude Opus 4.6, Claude Sonnet 4.6, and later models. Requests on Claude Opus 4.5, Claude Sonnet 4.5, Claude Haiku 4.5, or earlier models stay at the standard rate.